`event.type` decides what a basic Python SDK consumer does with each item on a Claude Managed Agents (beta) stream. For `agent.message`, the loop walks `event.content` and prints `block.text` from the blocks whose `block.type` is `"text"`. Both `session.status_idle` and `session.error` end the loop. Here `stream` comes from `client.beta.sessions.events.stream(session.id)`.

```python
for event in stream:
    match event.type:
        case "agent.message":
            for block in event.content:
                if block.type == "text":
                    print(block.text, end="")
        case "session.status_idle":
            break
        case "session.error":
            break
```